Routing downloads by ID prefix is unreliable in the Claude Compliance API for Claude Enterprise. A single `generated_files` array on a chat message can contain both `claude_gen_file_01TbR8wAcCeFhJkLnPqStUvX` and `claude_file_01Qm7RzKdTgWnYbVx3HcLpE5`. For content downloads and metadata requests, the ID's origin, such as the array that listed it, determines the endpoint. Deleting files that Claude gave a user is the only case where the prefix counts; for downloads and metadata, IDs are opaque strings.